**`stream.text_stream` in the Anthropic Python SDK**

`text_stream` is what you iterate over to get the text of a streamed Claude response in Python. It lives on the object produced by the `client.messages.stream(...)` context manager, which you open in a `with` statement. Each loop iteration yields a piece of text, and this example prints each one immediately:

```python
import anthropic

client = anthropic.Anthropic()

with client.messages.stream(
    max_tokens=1024,
    messages=[{"role": "user", "content": "Hello"}],
    model="claude-opus-5-6",
) as stream:
    for text in stream.text_stream:
        print(text, end="", flush=True)
```